Six travel tasks each have their own component in one Claude plugin from Amadeus. Tours and activities go to `activity-search`, airline codes to `airline-code-lookup`, a combined airport and city typeahead to `airport-city-search`, city keyword matching to `city-search`, priced flight offers to `flight-search`, and airports around a coordinate to `nearest-airports`. All six help write application code for the Amadeus Travel Builder APIs, and they ship in the Amadeus Travel Builder plugin.